**Q: I've created a few dozen skills, but calling `GET /v1/skills` on the Claude API only gives me 20 back. Did the rest get lost?**

You are most likely seeing the default page size. The List Skills endpoint returns 20 results per page unless you say otherwise. The optional `limit` query parameter, a number, controls how many come back in one response, and it accepts values from 1 to 1000.

```bash
curl "https://api.anthropic.com/v1/skills?limit=100" \
    -H 'anthropic-version: 2026-10-21' \
    -H "Authorization: Bearer $ANTHROPIC_API_KEY"
```

With `limit=100`, a single page can hold up to 100 skills. The maximum is 1000, so a collection larger than that still needs several requests, each passing the previous response's `next_page` value as the `page` parameter.